**A closed stage is not proof of finished work**

A stage of a workflow run in Claude Managed Agents (beta) can be marked closed because the agent-written program moved past it, or because the whole run ended while the stage was open, and the closing event is silent on whether its work got done. To display the stage's name, look up `workflow_run_phase_id` among the `phases` sent in `workflow_run.created`. To link the closing to its opening, use `phase_started_id`. The opening and closing events are `workflow_run.phase_started` and `workflow_run.phase_ended`.